When users report that they cannot update the Claude app on their Macs, permissions tied to the folder are the thing to examine. Two locations are possible, and they differ in what an update demands: the system-wide `/Applications` needs administrator access plus write permissions, and the per-user `~/Applications` does not need administrator privileges. Troubleshooting this problem in Claude Desktop for macOS therefore means finding out where the app was installed.